Hana, a violin teacher, used Log out of all devices after misplacing a tablet. That ended the Claude session on her Android phone too, and she wonders whether she must rebuild the practice-hours tracker Claude made for her home screen.

Rebuilding probably isn't needed. The tracker is a Claude-made widget in Claude for Android, in beta on the Pro, Max, and Ultra plans. If she signs back in to the same account within 30 days, her widgets usually come back by themselves. The hours she entered don't return, because entries are lost when a session ends.

Otherwise, she restores each widget by hand: she opens it in Artifacts in the Claude app, taps "Allow" if it asks, and chooses it again on her home screen.